**As someone who builds integrations, I'd expect owners to feel shortchanged if an AI recommends a manual step. Does the build-connector skill avoid suggesting one?**

No, it takes the opposite view. The build-connector skill in Anthropic's Small Business plugin states that "Recommending the manual step is often the right call, and owners respect being told which is which." The context is its gotcha about choosing clever over boring, where a fragile automation, such as driving a tool's web interface, is compared with a plain weekly CSV export. The skill says "often," not always. Its guidance is for Claude to tell the owner which option is the fragile automation and which is the dependable manual step, and to recommend the manual one where it fits.